At the top of the effort scale (the Claude API levels for token spending), `xhigh` and `max` on Claude Haiku 5.5 pay off only where evals show a quality gain. Anyone considering them should also compare Claude Sonnet 5.6 on performance, cost and speed. Neither level accepts `thinking: {"type": "disabled"}`, which returns a 400 error. Omit `thinking`, or request adaptive thinking:

```json
{"thinking": {"type": "adaptive"}, "output_config": {"effort": "xhigh"}}
```